**Is there any way to check the support desk's new diagnostics tool in single-agent-loop-kit without making model calls?**

There is a test file for that. The v1 change in the support-desk as-tool run of anthropics/single-agent-loop-kit added `tests/test_diagnose_device.py`. It covers `diagnose_device`, the router tool that calls the `diagnostics` subagent and returns a structured, checked result. The tests exercise three paths: the two failure paths and the happy path, meaning the case where the call succeeds. They run with no model involved. The model-backed evaluation of v1 was done separately, through `evals/run_eval.py`.